Where an agent's tools execute is a choice on Claude Managed Agents. By default, a team can hand orchestration and tool execution alike to cloud containers that Anthropic manages. Some teams want to control tool execution themselves, keeping network egress, the filesystem, and the agent's code inside their own environment, such as a Virtual Private Cloud (VPC). Since the harness calling Claude (the brain) is separate from the code-running sandbox (the hands), Anthropic can offer those teams self-hosted sandboxes.